**Yardi Matrix in the Claude Marketplace**

Yardi Matrix is a plugin listed in the Claude marketplace on claude.com, where it is described in one line as "Real estate market intelligence from Yardi Matrix." The page carries an "Add to Claude" link, which is how the plugin is offered for use with Claude.

The listing presents the plugin as a way to ask questions. According to Yardi Matrix's marketplace description, a user asks straightforward questions about three kinds of subject (properties, markets and portfolios) and gets the answers from Yardi Matrix.

Two of the capabilities that the listing claims concern finding properties and measuring them. On the search side, the plugin can look up properties by location, by owner or by risk profile. On the measurement side, it can pull rent trends and occupancy metrics. A question about which properties a given owner holds falls under the first capability, while a question about how rents have moved falls under the second.

The intended audience is stated explicitly. The listing says that Yardi Matrix is designed for analysts, investors and asset managers, and it characterizes these users as people "who need reliable real estate data quickly to make informed decisions." The stated aim therefore combines the reliability of the data with the speed of getting it, both in service of a decision.